How little does it take to start? A developer for a youth soccer league wants Claude to handle PDF registration sheets now and add form filling later in the season.

An Agent Skill on Claude Platform can begin as one file. `SKILL.md` contains YAML frontmatter with `name` and `description`, followed by Markdown instructions. As the Skill grows, extra files are bundled beside it and referenced by path, and Claude loads them only when needed:

```markdown
---
name: pdf-processing
description: Extracts text and tables from PDF files and fills forms. Use when working with PDF files.
---

## Overview

For advanced features, see ./reference.md. If you need to fill out
a PDF form, read ./forms.md and follow its instructions.
```

With `SKILL.md` in a `pdf/` folder, those paths refer to `pdf/reference.md` and `pdf/forms.md`.